Retrying after a crash and avoiding multiple replies are the aims of two practices in Anthropic's "Building always-on agents." To let an always-on agent answer once when a user sends several consecutive messages, the background worker batches pending events into one run, or period of work. To let a replacement worker retry an event after its predecessor dies partway through, each worker begins by pulling the latest events upon waking. That second practice means treating the durable list of events, known as the event inbox, as the source of truth.